No decision is coming if, right after you submit, the Verification Portal says your organization isn't eligible yet; in that case the Enterprise Frontier Safeguards (beta) application was never sent to Anthropic. A submission that went through is marked **In review** on its page. There's also a case where no form appears at all because the company is eligible already. The sign is a button like **Accept terms** or **Set up organizations**, and the next step is Finish setup.